**FileChanged versus PreToolUse in Claude Code**

FileChanged is the Claude Code hook event to use when a hook should run because a specific file changed on disk, whatever wrote it. It is the better fit than a PreToolUse hook that matches file-editing tools by name. The trade-off is timing and control: unlike PreToolUse, FileChanged hooks run after the change and have no decision control, so they can't block the write.